**Which tool helpers take definition fields as a last argument?**

Additional fields of a tool definition reach the Anthropic TypeScript SDK's tool helpers in one of two places. The schema-based helpers `betaZodTool`, `betaStandardSchemaTool` and `betaTool` read them from the object that also holds the tool's name and input schema. A second group expects them in the final argument position. The helpers in that group are `mcpTool`, `mcpTools` and `betaMemoryTool`.